# Worked example: mapping a release process in Claude Whiteboards

Priya leads a small product team on a Team plan, where the Claude Whiteboards beta is on by default. Claude Whiteboards is a shared board on which Claude draws and organizes ideas alongside the people using it. Her team's release process is undocumented, and she wants to see it whole.

**Starting.** In a chat, she asks Claude: "Map this process on a whiteboard from start to finish." A whiteboard can begin from any chat with a request like this.

**Unloading.** She dictates a brain dump of everything she remembers, in no particular order. Claude groups the related ideas, orders the steps, and connects the steps that depend on one another.

**Reshaping.** The first layout doesn't show timing well, so she asks Claude to turn the board into a timeline. Regrouping the board by theme was the other option she considered.

**Finding gaps.** Something seems absent between testing and launch. Priya asks what's missing between those two steps, and Claude adds suggestions to the board. They are there for her to check, so she reads each one.

**Narrowing the question.** One corner of the board is confusing. She drags across that region and asks Claude about just that part.

**Working live.** Her teammate Tomás is on the board at the same time and rearranges several steps, which anyone on a board can do. When he mentions a problem, Priya follows him around the board to see what he's looking at.